**Claude Desktop: platforms, plans, and first launch**

Claude Desktop is the application that puts Claude directly on a person's computer. Versions exist for macOS, Windows, and Linux, with the Linux version in beta.

The minimum operating systems are macOS 13 (Ventura) on a Mac and Windows 10 on a PC. Linux users need Ubuntu 22.04 LTS+ or Debian 12 (bookworm)+, and both x64 and arm64 machines are supported.

On macOS and Windows, setup takes four steps. The user picks the version for their operating system and clicks "Download," opens the downloaded file to finish installation, launches Claude, and signs in with their account. Mac users find the app in the Applications folder, and Windows users find it in the Start menu.

What the app offers after sign-in depends on the plan. Chat is included with every plan: Free, Pro, Max, Ultra, Team, and Enterprise. Claude Cowork is limited to the paid plans, which are Pro, Max, Ultra, Team, and Enterprise, and it works in Claude Desktop on all three operating systems, including the Linux beta.

Cowork takes the agentic capabilities of Claude Code and presents them in a visual interface, so a user can delegate a complex, multi-step job without opening a terminal. It reads local files directly, with no manual upload, and handles long-running work such as research synthesis, file organization, and document generation. A person on the Free plan can therefore install Claude Desktop and chat, but needs a paid plan to hand such tasks to Cowork.